**Decision guide: how Claude Duet reaches a tool, site, or file**

Claude Duet, Anthropic's proactive agent for work, has several routes to the places where work happens. This guide reflects the release of December 10, 2026, which runs on Claude Opus 5.5 by default.

**The tool has a connector or plugin.** Use the Claude Marketplace, which offered over 15,000 connectors and plugins for linking Claude Duet to business tools.

**The site has no connector.** Claude Duet can use its own remote browser. You can watch that browser as it works. Anthropic noted that users had no such view when the research preview first opened, so a task like signing in may have stalled.

**The site needs a login.** In eligible countries, Claude Duet can sign in with logins you have saved in 1Password. Its browser and secure form are designed not to see your credentials. A built-in password manager was planned as of December 2026, and Anthropic said it would come soon.

**A step calls for you in person.** Take over the browser at any time, complete a step like signing or paying for something, and then hand control back to Claude.

**The work is on your Mac.** Computer use on the Mac is available if you opt in.

**It only needs to read certain files.** Give it read-only access to the files you pick.

Important actions also pass through a check. Before one of them, a separate safety system called a classifier confirms that what Claude Duet is about to do is in line with what you asked for. The same safeguard protects Claude and Claude Code. If you want to clear what has built up, you can delete your history or reset what Claude Duet remembers, and it asks before learning your writing style.